**Artifact templates in Claude Code**

Artifact templates on your claude.ai account also work from Claude Code, in sessions where artifacts (pages published to claude.ai) are available. The Claude Design template is for a visual design. The Claude Docs template is for a document that other people will read and edit. An account can include more, such as Sheets, Whiteboards, or Data. To find out which your session has, ask Claude to list the artifact templates available to you. On Team and Enterprise plans, a template must be turned on for the organization.